Abridge and Engine are two customers of Attention, the AI sales platform that uses Claude as its reasoning engine. According to Anthropic's Attention case study, Abridge, an AI healthcare company, saw a 5x improvement in coaching efficiency. Engine's go-to-market team was collectively saving over 250 hours per week. The case study ties these results to a reasoning layer good enough that sales teams trust it in live deals.